Moving data into or out of an SAP HANA database as CSV, Excel or JSON can be requested from Claude Code, and so can profiling the quality of the data and validating it. These tasks make up the data tools category, one of eight categories of key capabilities in a Claude marketplace plugin. The plugin in question is SAP HANA CLI.